Thread safety and fork safety differ for `Anthropic::Client` in the Anthropic Ruby SDK. Instances of the client are threadsafe, so several threads can send Claude API requests through the same object. Fork safety comes with a condition: an instance is fork-safe only when it has no HTTP requests in flight. The client's thread safety does not extend to the rest of the `anthropic` gem. Unless otherwise specified, the SDK's other classes have no locks protecting their underlying data structures.